A radio-ad copywriting tool must keep Claude's scripts within a word limit. Its test script gives any overlong script a second try, and the saved row ends up with the second try's passing grade beside the first try's token counts.

Any eval runner that can re-run a failed case needs explicit case-retry semantics: a decision about which attempt's grade, transcript and usage land in the results. The recommended default for a Claude app is strict per-attempt scoring. Under it, an ad that fit the limit only on retry counts as a fail, unless the person who owns the eval deliberately decides otherwise. Whichever rule is chosen, every attempt is counted in cost, so both tries at that ad appear in the spend total, and the row's grade, transcript and `usage` must come from the same model call.